# Test plan: error recovery in a Messages API client that uses async tools

The client under test sends Claude Messages API requests with the wait tool, running results (`status: "running"`) and late results (results that follow an earlier one for the same call). Each case triggers a 400 error and checks the recovery.

**Case 1: advisor model without async support.** Expect `cannot be used as an advisor in a request that uses async tools`. The client may set the advisor tool's `model` to a supporting advisor model or remove the tool. It must warn that either change can fail the prefix check when `messages` have thinking blocks, and that removal has its own conditions.

**Case 2: `compaction` parameter after all calls ended.** This parameter belongs to compaction on demand. With a running or late result in `messages`, expect `` `compaction` cannot be used with a running or late `tool_result` ``. The client omits the parameter and uses compaction at a token threshold, a `context_management` edit that works with async tools.

**Case 3: case 2 plus a `compaction` block from compaction on demand.** Threshold compaction is rejected here. The client turns the async calls into ordinary calls before it uses the parameter again.

**Case 4: `tool_reference` blocks in a running or late result.** Expect ``a `tool_result` that holds a `tool_reference` block``.
- First result: one final result with only the blocks replaces it once the tool has finished.
- Progress update: the blocks are removed and an emptied result is dropped. If the `user` message is then empty, nothing is sent until the call's next result is ready.
- Late result that ends the call: the blocks are removed, and emptied `content` gets short text on how the call ended.

Claude doesn't receive removed blocks.